**Q: I thought `suppressOriginalPrompt` only worked in `UserPromptSubmit` hooks. Do I have to move my logic out of `UserPromptExpansion` to use it?**

No, that limitation is out of date. Version 0.3.238 of the Claude Agent SDK for TypeScript added `suppressOriginalPrompt` to the output of `UserPromptExpansion` hooks, matching what `UserPromptSubmit` hooks already offered. The field has the same name in both places.

What matters is the SDK version your project has installed. On 0.3.238 or later, your `UserPromptExpansion` hook can include `suppressOriginalPrompt` in its output, and the logic can stay where it is. Before that release, `UserPromptExpansion` hook output lacked the field that `UserPromptSubmit` had.